**Q: My manager thinks the trial data Claude returns is some old snapshot. Where does the ClinicalTrials.gov connector really get it, and how fresh is it?**

The underlying data is refreshed every day. Claude's ClinicalTrials.gov connector queries ClinicalTrials.gov's RESTful API v2, and that API accesses a PostgreSQL database updated daily with trial registration data. Study sponsors submit that data.

The database is structured, with fields for conditions, interventions, locations, eligibility criteria, outcome measures and study design parameters. The conditions field uses MeSH terminology. So you can tell your manager that the connector reads from the registry's own API and its daily-updated database.